**Picking up another directory's plugins mid-session**

When a Claude Code session relocates to a directory whose settings enable certain plugins, those plugins take effect along with the relocation. Plugins that still have to be installed are the exception and aren't applied. No full re-read warning interrupts the change, even though such a warning pauses `/reload-plugins` when a reload would make the conversation miss the prompt cache. The command that moves the session is `/cd`, and this plugin behavior needs Claude Code v2.1.246 or later.